**Server-side fallback has fewer candidates on some threads**

Server-side fallback on a Claude API message thread (beta, `message-threads-2026-08-12`) can use a fallback model only if the API can rebuild the thread's stored conversation for it. When it can't, the model is skipped and no error is raised. The API might skip Claude Opus 5.5 on a Claude Opus 5.6 thread, or Claude Sonnet 5.5 on a Claude Sonnet 5.6 thread. Should the requested model refuse with no fallback model left, the refusal is your response. To reach a skipped model, send the full conversation without a thread.